**Getting a per-file view of context in Claude Code**

*I use `/context` a lot and like the category totals, but I'd love to drill down to individual files. I assumed categories were as detailed as it gets. Is there anything finer?*

There is, with one condition: it applies in Claude Code's fullscreen mode. While in fullscreen mode, add `all` to the command:

```
/context all
```

That shows the per-file list. The plain `/context` command gives the live breakdown of context window usage by category, with optimization suggestions and the CLAUDE.md and auto memory files that loaded. Reach for `/context all` in fullscreen mode when you want to look at usage file by file.